**Steps before Fable can advise on plans that bill it to usage credits**

On some plans, Claude Code charges Fable usage to usage credits, including when Fable serves as the advisor that Claude consults mid-task (a deprecated feature). If the account requires consent to that billing, acceptance comes first and advisor selection second:

```
/model fable
/advisor fable
```

Between the two commands, the user chooses to continue on Fable. That choice has a side effect: besides recording the consent, it saves Fable as the selected model. The consent step goes through `/model fable`, not through the advisor command.